**Channel access in the thread of a personal-connector task**

Channel access in Claude Tag (Claude in Slack) is the access an admin applied to a channel, including the Claude Tag connectors attached to it. It governs what happens when other people ask Claude for something inside a thread where one member's personal-connector task is running. Those requests run with the channel's access. They don't run with the member's personal connectors, meaning the tools, like a calendar or email, on that member's own claude.ai account.